A backend that calls the Sessions, Agents, Environments, Vaults, or Memory stores endpoints of Claude Managed Agents can be limited to trusted IP ranges. So can its calls to Messages, Message Batches, Token counting, Models, Files, and Skills in the Claude API. An API key and a Workload Identity Federation token face the same address check. What an agent does on the network within the Claude Managed Agents runtime is outside that check, as is the agent itself. The control that draws this boundary is the Claude Platform organization's IP allowlist, currently in beta.